Oren leads the analyst team at an advisory firm. A prospect's paperwork has arrived with one blurry scan, one old statement and what seems to be the same account submitted twice. He wants these problems listed in one place before anyone builds a proposal on the numbers.

In Anthropic's Claude for Financial Advisors plugin, the prospect-intake skill's analyst handoff template has a section for this, called Data Quality Flags. It is a three-column table:

```markdown
| Account/Line Item | Flag | Note |
|---|---|---|
| [account or holding] | [illegible/partial scan · missing cost basis · stale statement date · duplicate account] | [detail] |
```

The template offers four flag types: illegible/partial scan, missing cost basis, stale statement date, and duplicate account. Each row names the account or holding affected and adds detail in the note. Oren's prospect would get rows flagged illegible/partial scan, stale statement date and duplicate account.